**Q: My understanding is that Claude was used beyond the engineering team on T-Mobile's T-Mix launch, including by product people and designers. Correct?**

A: Correct. For T-Mix, T-Mobile's offering that lets customers personalize wireless plans and choose benefits, Claude helped product and design teams review requirements and shape the experience. It also helped engineers write, change, test, and refine the code. Anthropic's December 17, 2026 article did not credit Claude alone for the timeline: it said these capabilities, combined with T-Mobile's modernized technology and engineering expertise, helped make the launch possible in months. The article added that the same approach was changing how T-Mobile develops experiences throughout T-Life, its app for managing wireless service and accessing benefits.